**I'm debugging retrieval in my Claude API RAG app. I thought cosine similarity ran from 0 to 1, with 0 as the bottom of the scale. Is that wrong?**

Yes, the range is wider than that. Cosine similarity, the cosine of the angle between two vectors, runs from -1 to 1. Read the values this way:

- Close to 1: high similarity.
- 0: the vectors are perpendicular, meaning no relationship.
- Close to -1: very different.

Zero therefore sits in the middle of the scale. In a retrieval-augmented generation (RAG) pipeline, where the score compares a query embedding with stored chunk embeddings, the most relevant chunk to send to Claude is the one scoring nearest to 1.